**Code review: an agent created inside a request handler (Claude Managed Agents, PHP SDK)**

The submitted handler:

```php
use Anthropic\Client;

function handleRequest(string $environmentId) {
    $client = new Client(apiKey: 'your-api-key');

    $agent = $client->beta->agents->create(
        name: 'Coding Assistant',
        model: 'claude-opus-5-6',
        system: 'You are a helpful coding assistant.',
    );

    return $client->beta->sessions->create(
        agent: $agent->id,
        environmentID: $environmentId,
    );
}
```

**Comment 1: move `agents->create` out of this function.** The order is right, since the agent exists before the session. The placement is wrong. Agents in Managed Agents are persistent objects, so this handler makes another agent on every request when one would serve all of them. Production code should run the create call during setup, keep the ID it returns, and hand that ID to each `sessions->create` call.

**Comment 2: consider dropping in-code creation entirely.** This agent's definition is fixed, and nothing here needs programmatic provisioning, which is the case that in-code creation is meant for. The recommended route is to describe agents and environments in version-controlled files and sync them with the `ant apply` CLI command.

**Comment 3: remove the hardcoded key.** The `apiKey:` argument is valid, but it is for situations where one specific key has to be injected. Plain `new Client()` picks up `ANTHROPIC_API_KEY`, `ANTHROPIC_AUTH_TOKEN` or an `ant auth login` profile, and it is the preferred choice for local development.

The revised handler:

```php
function handleRequest(string $agentId, string $environmentId) {
    $client = new Client();

    return $client->beta->sessions->create(
        agent: $agentId,
        environmentID: $environmentId,
    );
}
```

`$agentId` is the stored ID from the one-time creation step.